**Q: Our company is on Claude Enterprise and uses Claude Tag. Can I work with it from PHP, including the Slack channel settings and some usage numbers?**

Yes. The Anthropic PHP SDK added Claude Tag endpoints for Claude Enterprise organizations in version 1.3.0 (2026-10-23).

For the rest of your list, look to version 1.8.0 (2026-11-10). It added `reply_mode` to the Claude Tag Slack channel settings, and it added Claude Tag metrics to two analytics reports: the summaries report and the users report. Version 1.3.0 is the minimum for the endpoints themselves, while `reply_mode` and the metrics need 1.8.0 or later.